**Is there one simple rule for carrying Claude's thinking from one API request to the next?**

Yes: take the response's `content`, leave it unchanged, and add it to `messages` as a single assistant message.

How strict the rule is depends on what comes next. If your next request returns tool results, it is required, and every thinking block from the turn in progress has to be included. If the next thing is a later user turn, it is recommended. In that case the Claude API decides by model which blocks to keep and which to strip, and it bills you only for those that it keeps. Following the one pattern in both cases means your code never has to tell the two apart.